`claude-haiku-5-5` is the model ID of Claude Haiku 5.5, a model that thinks by default. Its thinking tokens count toward `max_tokens`, so the limit has to cover the thinking as well as the reply. Anthropic's Python example for the Message Batches API, which processes Messages API requests asynchronously, wants only a one-word sentiment label from this model. It still sets `max_tokens=1024`, and pairs that limit with low effort:

```python
from anthropic.types.message_create_params import MessageCreateParamsNonStreaming

params = MessageCreateParamsNonStreaming(
    model="claude-haiku-5-5",
    max_tokens=1024,
    output_config={"effort": "low"},
    messages=[{
        "role": "user",
        "content": "Classify as positive/negative/neutral (one word): The product quality is excellent!"
    }]
)
```